**Q: With the `ant` CLI I pass `--instructions` when I create a Claude Managed Agents dream. I assume the Console has an equivalent way to steer it?**

A: Yes. When you create a dream in the Console, toggle **Use custom instructions** and enter a steering prompt. A dream is the batch job that reads an existing memory store and past session transcripts, then writes distilled memories into a new store. Its instructions are optional, and they shape how the dream organizes what it extracts. Anthropic's "Agents that remember" workshop from Code with Claude 2026 offers this example prompt: "I am attending CwC, and I want to remember what I've learned." The workshop passes the same sentence to `--instructions` in its `ant beta:dreams create` command.